Besides marking the first start of a dynamic workflow run, `workflow_run.status_running` signals resumes in Claude Managed Agents (beta). Runs pause when the session reaches its budget, the spending cap set at session creation, and they resume when the budget is raised or removed. Each such resume sends the event again. Interrupts are the exception: a run that resumes after an interrupt might not send `workflow_run.status_running` at all.